**We reach Claude through a cloud provider instead of the direct API. I had the impression that Anthropic SDK middleware was a Claude API-only thing, or maybe still beta elsewhere. True?**

That impression is wrong. SDK middleware, the hook that runs your code before a request is sent and after the response is received, has stable status on all of these platforms:

- Claude API
- Amazon Bedrock
- Amazon Bedrock (bedrock-runtime)
- Claude Platform on AWS
- Claude Models on Google Cloud (Anthropic managed)
- Claude Models on Google Cloud (Google managed)
- Microsoft Foundry

So AWS, Google Cloud and Microsoft Foundry users get the feature at the same stable level as developers who call the Claude API directly.